A trivia game on Claude Haiku 4.5 gets tidy questions by writing the first words of the model's answer itself. Each request closes with an assistant message that reads "Question:". When the developer changes the model ID to `claude-sonnet-5-6`, every round fails.

That technique is called prefill, and Claude Sonnet 5.6 doesn't allow it. A request whose last turn is a prefilled assistant message gets a 400 error:

```text
This model does not support assistant message prefill. The conversation must end with a user message.
```

The final entry in `messages` has to be a user message. Prefill code arriving from Claude Sonnet 4.5, Claude Sonnet 4 or Claude Haiku 4.5 breaks in this way. The game should delete the trailing assistant turn. Since its purpose was output format, structured outputs, which hold the reply to a JSON schema, are the replacement.